Halfway through a setup script for a ski-resort lift-pass system, a developer gets stuck on one question: how will Anthropic obtain the keys that check signatures from the resort's identity provider?

The answer goes in the `jwks` field of a Workload Identity Federation (WIF) federation issuer, the Claude Platform record that registers an OIDC identity provider. The field takes one of three shapes when the issuer is created through the Admin API, and the provider decides which one fits:

- A provider that serves `/.well-known/openid-configuration` at the issuer URL uses `{"type": "discovery"}`.
- To point straight at a JWKS endpoint (the address that serves the key set), use `{"type": "explicit_url", "url": "..."}`.
- A provider that is not reachable from the public internet needs its key set uploaded with `{"type": "inline", "keys": [...]}`.

The resort's provider runs on a private network only, so the developer picks `inline`.